**Roughly 10K tokens of tool schemas: the point to defer them**

Once the tool definitions in a Claude API request exceed about 10K tokens, it pays to stop loading all of them up front. Applications that connect MCP servers get to that size fast. The mechanism is tool search: mark the tools that are seldom used with `defer_loading`, and their definitions enter the context only at the moment they are required. With less schema text than that, leave the definitions loading normally, because the extra step of searching for a tool is overhead at that scale.